**Q: My understanding is that flattening ASM with the instrument-data-to-allotrope skill gives one row per measurement, with analyst and instrument repeated each time. Is that correct?**

Yes. In this skill from Anthropic's Bio-Research plugin, the core principle for converting hierarchical ASM JSON to 2D CSV is that each measurement becomes one row and metadata is repeated per row. Details such as the analyst, the measurement time and the instrument appear on every line, as in the cell-counting example from the skill's flattening guide:

```csv
sample_id,viable_cell_density,viable_cell_density_unit,viability_percent,analyst,measurement_datetime,instrument_serial_number,instrument_model
Sample_A,2500000,(cell/mL),95.2,jsmith,2024-01-15T10:30:00Z,VCB001,Vi-CELL BLU
Sample_B,1800000,(cell/mL),88.7,jsmith,2024-01-15T10:30:00Z,VCB001,Vi-CELL BLU
```

The two samples have different density and viability values, while `jsmith`, the timestamp, `VCB001` and `Vi-CELL BLU` occur on both rows.